What else might have been exposed? Ask this after archiving a research preview MCP tunnel in claude.ai whose banner says "This is a beta tunnel," because the answer completes the leak response. When the only further exposure is an Owner's account, you secure that account and check each tunnel. A possibly exposed private key, cluster, or host takes precedence over that case. Any of them sends you to the procedure that handles an exposed Owner's account too: responding to a compromised MCP tunnel.